Wine shop staff paste label text into a cataloging tool that insists on a vintage year for every bottle. Some sparkling wines print no year at all. For those, the tool now shows a year nobody can find on the label, or fails again on each retry.

The schema is the cause. With structured outputs (schema-shaped JSON) or strict tool use on Claude Opus 5.6, a required value that the input text lacks leaves two bad outcomes: the model can invent one, or the response can fail to match the schema. Retrying might not change that.

The field should become optional, or accept `null`:

```json
{ "anyOf": [{ "type": "integer" }, { "type": "null" }] }
```

Prompt and schema also have to agree. If the prompt says "return null when no vintage is printed," the schema must permit `null` for that field.